**How to turn on fast mode in Claude Code on Google Cloud**

Fast mode is a Claude Code setting that stands in contrast to standard speed. Since Anthropic's changelog announcement of November 10, 2026, it has been supported when Claude Code runs on Google Cloud. These steps follow the conditions Anthropic gave.

1. **Update Claude Code.** Support for fast mode on Google Cloud comes with version 2.1.322. Anthropic's instruction was: "Update to Claude Code 2.1.322 or later to get it." An installation older than 2.1.322 needs the update first.

2. **Use the supported model.** Anthropic announced the Google Cloud support for Claude Fable 5.2, so the session should be running that model.

3. **Confirm the region.** The regions named in the announcement are Global, US, and EU.

4. **Switch fast mode on.** In the Claude Code terminal, enter the slash command:

```
/fast
```

The image accompanying Anthropic's announcement showed exactly this step: a Claude Code terminal running Fable 5.2 via Google Vertex AI, where `/fast` turned fast mode on.

Steps 1 through 3 cover version, model and region, the three conditions that Anthropic attached to the feature. Step 4 is the action taken inside the terminal once those conditions are met. Anthropic also noted one outcome outside the user's control: should Google Cloud refuse fast mode, Claude Code continues at standard speed.